Get Compliance Role, the Claude API endpoint at `GET /v1/compliance/organizations/{org_uuid}/roles/{role_id}`, defines two request headers. `anthropic-version` is a string, and the reference example sets it to `2026-10-21`. `x-api-key` is also a string, but it is marked optional. In a curl command the version header is written like this:

```bash
-H 'anthropic-version: 2026-10-21'
```